**Claude Science plugins and the sites they cover**

Some Claude Science plugins (beta) look things up on public websites. When Claude can't reach a site that a plugin covers, add that plugin. On Team and Enterprise plans, an Owner may need to add it first. OpenAlex is a specific case: if Claude can't search it for papers, its site, `api.openalex.org`, may be waiting to be allowed.